**Q: How is `153.61.208.0/20` divided up? Does each half do something different?**

Yes. This Anthropic outbound range, a source of requests to your systems, holds two smaller ranges:

- `153.61.208.0/21` is listed for file downloads.
- `153.61.216.0/21` is listed for Git hosts, connectors, webhooks, inference hooks, encryption key services, identity federation, OpenTelemetry trace deliveries and Claude Tag's connected services.

Every one of those traffic types can also arrive from `160.79.104.0/21`, which carries a mix. The breakdown isn't exhaustive, since some kinds of traffic aren't listed. Claude Platform on AWS is an exception too: its OpenTelemetry trace deliveries come from other addresses, which can change, and some calls there and on some other clouds and regions come from unlisted addresses. One rule for the `/20` covers both halves.